**Why would a company put Otter in every department when each team could pick its own meeting tool?**

The argument in Anthropic's case study on Otter is about information silos, where knowledge stays stuck inside one group. It says specialized tools get limited to specific teams because of cost constraints, whereas Otter's competitive pricing enables company-wide deployment, which breaks those silos down. Richard Tasker, Director of Product Management at Otter, said, "The value is in having everybody using the same AI meeting note taker regardless of which virtual meeting platform is used." He explained that this shared use is crucial for information exchange and for handoffs between teams.